The `unit-economics` skill in Anthropic's private-equity plugin (anthropics/financial-services) has Claude begin by identifying the target's revenue model and tailoring the analysis to it. SaaS and subscription companies call for annual recurring revenue (ARR), net retention and cohorts. Recurring services call for contract value, renewal rates and upsell. Transaction or usage-based businesses call for revenue per transaction, volume trends and take rate, and hybrids are broken down by revenue stream. For usage-based models, the skill says to focus on consumption trends and expansion patterns rather than traditional ARR metrics.